**Q: A remote MCP server we manage offers skills, but Claude never uses them in Claude Desktop. Am I missing a switch?**

Probably `skillsEnabled`. Claude Desktop v20.24353.0 (2027-01-05) added it to remote `managedMcpServers` entries for third-party (3P) deployments, and it is off by default. Once it's on, Claude Opus 4.8 and the models released after it can use the skills that the server offers, so check which model your users are on as well.

Turn it on only for servers that you trust. Skills can run code, and the server can change them at any time. The release also said to update Linux devices before deploying any new setting.